For a terminal install of Anthropic's Claude API reference skill, use `npx skills add https://github.com/anthropics/skills --skill claude-api`. The URL in that command is also where to read the skill's source, since it points to the Anthropic skills repository on GitHub. What gets installed is the `claude-api` Agent Skill, which you can add to any environment that supports Agent Skills.